A `[verify]` tag on every citation, along with a reviewer note at the top of the deliverable saying that sources weren't verified, is what Anthropic's claude-for-legal Product Counsel Plugin produces when no research tool is connected. The skills still function in that state, but checking the citations falls to the user. Since the citation guardrails rely on such a connection, the plugin's README recommends setting up a research tool before anything else, and it names CourtListener.